**Questions and answers: the origin and history of an RBAC Group in Terraform**

*Which tool reports where an Anthropic RBAC Group came from?*
The Anthropic Terraform provider, a public beta with the source address `anthropics/anthropic`, does so through its `anthropic_rbac_group` data source. A data source reads existing information, and an RBAC Group is a role-based access control group.

*What can be read about a group?*
Six attributes are available, all of them read-only. `id` and `name` describe the group, `role_ids` lists its attached roles, and `source_type`, `created_at` and `updated_at` cover how and when it was created and when it last changed.

*How does the data source show the way a group was created?*
The String attribute `source_type` carries one of two available values. It reads `"direct"` when the group was created directly, for example in the organization's admin settings. It reads `"scim"` when the identity provider provisioned the group.

*How can one tell when the group was made?*
`created_at` gives the moment of creation as an RFC 3339 timestamp. RFC 3339 is a standard format for writing a date and time, and the attribute's type is String.

*Is the most recent change visible too?*
Its time is. `updated_at` is likewise a String with an RFC 3339 timestamp, and it marks when the RBAC Group was last updated.

*Can a configuration set any of these values through the data source?*
It cannot, because the schema lists `source_type`, both timestamps and the other three attributes under Read-Only.